Tomás, a computer science student, wants his flashcard program to call Claude from code. He has never sent a request to a model, does not yet have credentials, and is unsure how a program carries on a back-and-forth exchange or gets output in a shape it can parse.

His starting point is "Accessing Claude with the API", the first module of the Claude Academy course "Building with the Claude API". Its eight lessons run in this order:

1. Accessing the API
2. Getting an API key
3. Making a request
4. Multi-Turn conversations
5. System prompts
6. Temperature
7. Response streaming
8. Structured data

The second and third lessons address his credentials and first call, the fourth his back-and-forth exchange, and the eighth his parsing question. The module closes with "Quiz on accessing Claude with the API".